Being able to trace each result back to the official source it came from is a property claimed by one legal-data plugin in the Claude marketplace. Its listing pairs that traceability with comprehensive jurisdictional coverage and with data that is continuously updated as laws change. The plugin is Lawstronaut, which connects Claude to the Lawstronaut MCP, a Model Context Protocol server.